Approving forty messages to job applicants can be a single decision when they are sorted into counted groups, such as interview invites, holds, declines and question emails for the "cannot assess" group. A summary of that kind opens with "Ready to send, pending your yes:" in the example from the hiring-screener skill in Anthropic's Small Business plugin. Grouping does not loosen the approval rule. The skill instructs Claude that the owner sees each message and each calendar invite before sending, without exception.